**The Lifesight Connector's 22 Tools, Compared by Group**

The Lifesight connector for Claude provides 22 tools for marketing measurement and budget planning. Sorted by purpose, they fall into three groups of nine, eight and five tools.

**Measurement and reporting (9 tools).** MMM in these names stands for Marketing Mix Modeling, one of the methods that Lifesight uses.
- `get_mmm_report`
- `list_mmm_models`
- `get_attribution_report`
- `compare_channel_measurements`
- `get_channel_saturation_curves`
- `get_geo_experiments`
- `get_creative_performance`
- `detect_spend_anomalies`
- `get_data_source_health`

**Budget planning (8 tools).**
- `get_current_budget_allocation`
- `compare_budget_scenarios`
- `start_budget_optimisation`
- `get_budget_optimisation`
- `save_budget_plan`
- `get_saved_plans`
- `request_plan_promotion`
- `get_approval_status`

**Other tools (5 tools).**
- `get_workspace_context`
- `switch_workspace`
- `check_figures`
- `get_cue_cards`
- `send_feedback`

The groups differ in subject. The names in the first group refer to models, attribution, channels, experiments, creative, spend anomalies and data sources. The names in the second group refer to budgets, scenarios, optimizations, plans and approvals. The two optimization tools use the spelling `optimisation`, with an s. The third group holds what remains, and its names mention the workspace, figures, cue cards and feedback.

A user reaches these tools by asking Claude questions in natural language, and the setup guide for the Lifesight connector supplies example questions to start from.